**Q: Doesn't checking answer quality after a thinking fix need hundreds of labeled examples? We can't staff that.**

A minimal eval is much smaller. For preserved-thinking fixes on the Claude API that affect model behavior (on Claude Opus 5.5, for instance), freeze 20-30 real conversations from your capture. Judge each conversation by whichever method is cheapest for the workload: golden outputs to diff against, a short rubric, or an automated checker. Then write a runner that replays one configuration at a time and reports the pass rate beside the break share, which is the share of conversations whose earlier thinking was invalidated. Plan for three arms, and get them approved as a single budget.